**Clicked Revoke on an exposed MCP tunnel token in Claude Enterprise and it failed. Keep retrying? And once it works, should I hold off until existing connections drop?**

Try a second time, but no more than that. If the revoke fails twice, leave the leak response and switch to the procedure for a compromised MCP tunnel. That rule holds for setup tokens and connect tokens alike.

When the revoke goes through, carry straight on. You don't wait for a revoked connect token's open connections to end. The next step is checking the tunnel's certificates and tokens, followed by deploying new connect tokens if the leaked credential was a connect token. Clusters or hosts that used it disconnect until they have a new one.